**What goes in each pull request when migrating deployments between agents?**

*We apply once per merged PR. I need our Anthropic deployments to survive a move to a new agent. How should I split the changes?*

Use two PRs, since the Anthropic Terraform provider needs two applies for this.

The first PR makes three changes: it adds a resource block for the new agent, points each deployment's `agent` argument at the new agent, and turns off deletion protection on the old agent. If an `agent` argument sets `version`, update that value as well.

The second PR removes the old agent's resource block. Merge it only after the first apply has succeeded.

The split matters because destroying or replacing an agent permanently archives all of its deployments, and the plan doesn't show that.